StudyFetch's study tools, powered by Claude, cover three functions listed in Anthropic's case study. They generate spaced-repetition flashcards, which are intended for optimal retention of material. They create practice questions that come with detailed explanations. They also provide real-time feedback on the responses students give. These tools sit alongside the platform's content processing and its interactive learning features, such as the Spark.E AI tutor.